**The Zoom plugin's web Video SDK skill targets the 2.3 line, correct?**

Yes. The documentation in the video-sdk/web skill states that it is based on Zoom Video SDK for Web v2.3.x. That skill belongs to the partner-built Zoom plugin for Claude in the anthropics/knowledge-work-plugins repository, at `partner-built/zoom-plugin/skills/video-sdk/web/SKILL.md`. The Zoom Video SDK for Web is a JavaScript library for building custom video sessions in the browser. The skill's guidance, such as using `attachVideo()` in place of the deprecated `renderVideo()` and calling `getMediaStream()` only after `join()` completes, was written against v2.3.x.